`cutting_data_basis` records, per operation, where the speeds and feeds came from in the CAM path (Fusion toolpath timing) of Claude for Manufacturing's quote-build skill. It takes three values. `plant_library` means the Plant context table or the named Fusion tool library. `estimator_entered` means the estimator typed the data in this run and it was recorded. `fusion_default` demotes the operation to rung 4, first principles, with the label "library defaults, not plant data". The skill sets the tool first, sets feeds last, and reads them back.